**I've been estimating a dream's token consumption from transcript sizes. Is there anything more accurate?**

Yes, the dream resource reports it. In Claude Managed Agents, `usage` on a dream (`Usage` in C# and Go) holds the exact totals, which are billed at standard API token rates for the model you selected. In Python:

```python
dream = client.beta.dreams.retrieve(dream.id)
print(f"status={dream.status} input_tokens={dream.usage.input_tokens}")
```

A dream is the research preview job that reorganizes a memory store from past sessions, and it runs asynchronously. While its status is `running`, `usage` updates as work progresses. After you cancel a dream, the fields might keep changing for a few seconds, so poll until they stabilize if you need the final count.